**Which endpoint does the MCP tunnels data handling status cover?**

*I'm annotating our internal list of Claude API paths with each one's data handling status. What path do I put down for MCP tunnels, and what goes next to it?*

Record `/v1/tunnels`. That is the applicable endpoint for the data handling status of MCP tunnels on Claude Platform, the research preview feature that connects a workspace to private Model Context Protocol (MCP) servers. Your entry would read:

| Endpoint | Zero data retention (ZDR) | HIPAA |
| --- | --- | --- |
| `/v1/tunnels` | Not eligible | Not eligible |

If your list has a notes column, add that tunnels are in research preview on every model, and that their security model describes the data-flow boundary and names Cloudflare as a subprocessor.